**Zoom Team Chat webhooks keep timing out on my handler. Fix?**

Respond fast and move the slow work elsewhere. Under "Webhooks Time Out", the team-chat deployment troubleshooting guide of the partner-built Zoom plugin, in Anthropic's knowledge-work-plugins repository, gives one instruction: "Respond fast and move long-running work to async jobs." A webhook is a request that Zoom sends to your endpoint, and an async (asynchronous) job is work that runs separately, so the response doesn't have to wait for it. If your handler finishes all of its processing before it replies, restructure it so that it answers the webhook quickly and hands anything long-running to an asynchronous job.